**Q: We already have an Admin API key for our Anthropic organization. That should be enough to list the workspaces for a federation rule, right?**

It isn't. The Claude API endpoint List Federation Rule Workspaces, `GET /v1/organizations/federation_rules/{federation_rule_id}/workspaces`, does not accept Admin API keys. It requires an OAuth access token that carries the `org:admin` scope, sent as a bearer token in the `Authorization` header. You can obtain such a token by running `ant auth login --scope org:admin`, or through a workload identity federation rule. Swap the Admin API key in your script for that token before calling the endpoint.